A newsroom's fact-checking agent was first deployed from the Kustomize overlay in the self-hosted Claude Managed Agents release archive. The team now manages it with Helm 4. GKE removed the Agent Sandbox `v1alpha1` API before the environment switched to `v1beta1`, so the sandbox chart has to be reinstalled, and an engineer wonders whether the install's origin changes anything.

It changes one flag. When both conditions hold, Helm 4 and a first install from the Kustomize overlay, `helm install` needs `--server-side=false`. The reinstall, run from the top directory of the server's release archive, becomes:

```bash
kubectl -n cma delete sandboxtemplates,sandboxwarmpools --all
kubectl -n cma delete secret -l owner=helm,name=cma
helm install cma kubernetes/chart --namespace cma -f cma-values.yaml --wait --server-side=false
kubectl -n cma rollout restart deployment
```

The namespace, release name, values files and `--set` options should be the environment's own.